**Format, Valid Syntax and Task Following**

Format, Valid Syntax and Task Following are the three criteria that the Claude Academy course "Claude with Google Cloud's Vertex AI" uses to evaluate code generated by a model.

- **Format** requires the response to return only the requested code type (Python, JSON or Regex) without explanations.
- **Valid Syntax** requires the generated code to parse correctly as the intended language.
- **Task Following** requires the response to address directly what was asked and to be accurate.